**Q: Can the SDK helper fall back to normal requests if the API won't allow message threads?**

Yes, if you opt in at creation. Message threads are the beta Claude Messages API feature that keeps a conversation server-side, and the API can refuse them, for example for an organization with HIPAA readiness enabled. In Python (`anthropic` 2.2.0 or later):

```python
import anthropic

client = anthropic.Anthropic()

thread = client.beta.messages.thread(
    model="claude-opus-5-6",
    max_tokens=16000,
    system="You are a support agent for Acme. Keep replies short.",
    unsupported_request_behavior="continue_unthreaded",
)
```

TypeScript uses `unsupportedRequestBehavior: "continue_unthreaded"`. On a `thread_unsupported_request` error, the helper then sends that turn and all later ones without the `thread` field. Leave the option off, and the error is raised to your code by default.